**Q: Rough week with nf-core/atacseq. One sample has low FRiP, another barely has any peaks, and my low-input library is full of duplicates. Where do I start?**

The bio-research plugin's reference for nf-core/atacseq 2.1.2 has troubleshooting advice for all three.

Low FRiP (a quality metric that the reference rates poor below 15%) may indicate over-transposition. Check library complexity in the `plotFingerprint/` output folder.

When a sample yields few peaks, there are two options. You can lower the threshold with `--macs_qvalue 0.1`, or use `--narrow_peak false` to get broader peaks.

As for the duplicates, the reference calls a high rate normal for low-input samples, and the pipeline removes duplicates by default.